A contractor inherits a browser video app for a recruiting agency and has no idea why candidates sometimes appear on screen and sometimes do not. She needs to see what the library is doing and which notifications arrive. The Zoom plugin's troubleshooting guide for the Zoom Video SDK on the web suggests two steps.

The first is turning on SDK logging at debug level:

```javascript
const loggerClient = client.getLoggerClient({
  level: 'debug'
});
```

The second is checking event flow by printing the payload of four events, `connection-change`, `user-added`, `user-removed` and `peer-video-state-change`, as they fire through `client.on()`:

```javascript
['connection-change', 'user-added', 'user-removed', 'peer-video-state-change'].forEach(event => {
  client.on(event, (payload) => {
    console.log(`Event: ${event}`, payload);
  });
});
```